**Claude Whiteboards**

Claude Whiteboards, launched in beta on November 10, 2026, is a shared board where a team brainstorms with Claude and collaborates in real time. A user can talk through a messy plan out loud, and Claude can turn it into a board holding a timeline with owners and dates. Anthropic gives the example of a retro meeting: everyone adds their notes, and Claude can group them by theme and draft action items for each person.